`managed.policies` in Claude apps gateway's `gateway.yaml` ties an identity provider (IdP) group to the model ids its members may use. An entry matches a group and sets `availableModels` with `enforceAvailableModels: true`, and the gateway enforces that list on every request. Here `team-platform` is pinned to its team id, and a `match: {}` catch-all keeps unmatched developers from getting every model in the catalog:

```yaml
managed:
  policies:
    - match: {groups: [team-platform]}
      cli: {availableModels: [platform-claude-opus-4-8], enforceAvailableModels: true}
    - match: {}
      cli: {availableModels: [claude-opus-4-8, claude-sonnet-4-6], enforceAvailableModels: true}
```